A vertical in the examples of Anthropic's anthropics/commerce-agents repository (retail, travel, telecom or entertainment) has four folders. `<vertical>/api/` is one FastAPI process holding the two mock backends, the two agent configs in `agent_config.py`, the vertical's own routes and presentation extensions, and the merchant router mounted under `/api/merchant`. `<vertical>/data/` has the fixtures that both backends load. `<vertical>/storefront-web/` and `<vertical>/merchant-web/` are Next.js apps built over `web-shared`, the npm package common to all the example web apps.